**Common mistake: looking for user profiles in the Admin API**

Developers who already manage workspaces or API keys with the Claude Python SDK often search `client.beta.organization` for a way to register end customers. That accessor belongs to the Admin API, which manages the organization itself. User profiles, the records that let Claude API requests be attributed to an end customer, are a separate API. Python reaches them at the top level of the client, through `client.user_profiles`.

The credential differs as well. On the Claude API, the `/v1/user_profiles` endpoints take a Developer API key or a token with the `workspace:developer` scope, from a person or service account with the developer role or higher. An Admin API key is the wrong credential for them.

A second slip tends to follow the first: assuming that registering a customer is enough. Registration and attribution are different calls. One creates the profile, and the other names it on a message request. A request sent without a profile isn't attributed to any customer.

This version gets both points right:

```python
profile = client.user_profiles.create(
    name="Example Corp",
    access_type="passthrough",
    external_user_details={"reference_id": "cust-123"},
)
message = client.messages.create(
    model="claude-opus-5-6",
    max_tokens=16000,
    messages=[{"role": "user", "content": "Hello"}],
    user_profile_id=profile.id,
)
```

The returned object's `id` is what connects the two calls, passed to `client.messages.create` as `user_profile_id`. TypeScript spells the first call `client.userProfiles.create`. Run the create call once per customer and save the ID on the customer's record, because the call isn't idempotent.